**GTK starter for the Zoom Video SDK on Linux: features, dependencies, how to launch?**

The videosdk-linux-gtk-quickstart template, as the Zoom plugin's video-sdk/linux skill describes it, is a native Linux GUI built on GTKmm 3.0. Video is rendered with SDL2 and Cairo, and audio is integrated through ALSA. It supports device hot-swapping, keeps your own video and remote video in separate panels, and has a chat system. Five packages are required, and the program you run is `./SkeletonDemo`:

```bash
sudo apt install -y libgtkmm-3.0-dev libsdl2-dev libasound2-dev libcurl4-openssl-dev cmake

cd videosdk-linux-gtk-quickstart/src
mkdir build && cd build
cmake .. && make

cd ../bin && ./SkeletonDemo
```